The nightly usage report at an insurance firm lists only employees near the start of the alphabet, and the data engineer who wrote it suspects his script stops too early. The script makes one call to the Claude API's List User Activity endpoint, `GET /v1/organizations/analytics/users`, which serves Claude Enterprise organizations using an API key with the `read:analytics` scope.

That endpoint sorts users by email address and uses cursor-based pagination, so one response may hold only part of the result. Each response has two top-level fields. `data` is the array of user activity rows. `next_page` is a cursor string for the following page, and it is null once no results remain. His script should keep fetching pages while `next_page` holds a string and stop only at null. The cursor is opaque, so the script should not try to parse meaning out of it.